**If I switch Claude off for a Slack channel, do people lose their DMs with it too?**

They don't, provided they have connected a Claude account. In Claude Tag admin settings, a channel's page has **Enable Claude Tag in this channel** at the top of its **General** tab, and a workspace's page has **Enable Claude Tag in this workspace** in the same spot. With the switch off, Claude stops responding to @-mentions there. One-to-one direct messages from members with a connected Claude account continue as before. These switches appear on the Enterprise plan and in Team organizations whose Slack configuration can't be reduced to a single on-or-off choice. A workspace's switch also leaves Claude running in any channel whose own switch is on.